A developer writes her own stream parser for a terminal-based shopping calculator and needs to know when a piece of Claude's reasoning is complete enough to save.

On the Claude API, a streamed thinking block opens with an empty `thinking` string, streams `thinking_delta` events, sends one `signature_delta`, and closes with `content_block_stop`. With `display` set to `"summarized"`, the data lines look like this:

```sse
data: {"type":"content_block_start","index":0,"content_block":{"type":"thinking","thinking":"","signature":""}}
data: {"type":"content_block_delta","index":0,"delta":{"type":"thinking_delta","thinking":"Compare both orders, then add tax."}}
data: {"type":"content_block_delta","index":0,"delta":{"type":"signature_delta","signature":"EqQBCgIYAhIM1gbcDa9GJwZA2b..."}}
data: {"type":"content_block_stop","index":0}
```

She should save the block at the stop event, once the signature has arrived. A `redacted_thinking` block, holding encrypted reasoning redacted for safety, arrives whole in `content_block_start`. An estimated token count can follow it, so the parser must allow for that event on a block with no text field.